**Q: Can Claude Haiku 4.5 look at screenshots? And could it take a 100k-word manuscript and rewrite the whole thing in one go?**

Screenshots are fine: Claude Haiku 4.5 accepts text and images as input. What it returns is text. The manuscript fits on the way in, because the model's context window is 200K tokens, or roughly 150k words. The rewrite is where you hit a ceiling. Claude Haiku 4.5 has a max output of 64K tokens, which is the limit on the synchronous Messages API. That is about a third of the context window's size, so a full-length rewrite of 100k words would have to be spread across several requests.